**What does "inference data retention enabled" mean in this error?**

*First week working with Claude Platform, and the key that I created in our cloud KMS won't attach. I don't follow the wording:*

```text
CMEK keys can only be attached to workspaces in this organization that have inference data retention enabled.
```

CMEK stands for customer-managed encryption keys, the feature that you're setting up. The message tells you that your organization uses legacy zero data retention (Legacy ZDR), while a key needs a workspace that retains data. The thing to change is the workspace's retention option. Switch the workspace to **Standard data retention**, then attach the key again. Only a workspace that retains data has the **Encryption key** setting at all.